**Q: An example is just input plus output, right? Claude can work out the rest, so I don't see why I'd write anything else.**

The pair alone is less than you should provide. Each example in a Claude prompt should also explain why its output is considered ideal. That added context helps Claude understand the reasoning behind a good response, not only its format. With a meal plan example, for instance, the output shows the layout, while a sentence noting that it gives detailed food choices and quantities and fits the athlete's goals and restrictions tells Claude which qualities made it good.